Samir is adding a trip assistant to a TypeScript site. He has two weather lookups ready and wants to send one question and get back the finished answer, without a `while` loop or pushing results into the conversation himself.

The beta tool runner in the Claude TypeScript SDK does that. He starts it with `client.beta.messages.toolRunner`, where `client` is his SDK client. In this code, `weatherTool` and `forecastTool` are his two lookups, each defined with the SDK's `betaZodTool()` helper, which pairs a Zod input schema with a `run` function:

```typescript
const runner = client.beta.messages.toolRunner({
  model: "claude-sonnet-5",
  max_tokens: 1024,
  messages: [
    {
      role: "user",
      content:
        "I'm packing for a three-day trip to Denver. What's the weather today and over the next few days?",
    },
  ],
  tools: [weatherTool, forecastTool],
});

const finalMessage = await runner;
for (const block of finalMessage.content) {
  if (block.type === "text") console.log(block.text);
}
```

Awaiting `runner` returns the final assistant message after all tool calls have settled. The answer is in that message's `text` blocks.